Kwame thinks a setting in anthropic-sdk-typescript has outlived its purpose. He would like to make it throw an error right away and ask for a major version to cover the change.

The repository's CLAUDE.md sets out a slower path. Retiring an option before a breaking release (a major version, or a minor one below 1.0) means keeping it working, marking it deprecated the way the language does, and removing it at the next breaking release. The option should fail when passed only if the old behavior can't be honored at all. `unrestrictedPaths` on the environment worker is such a case: it throws when passed for that reason.

Asking for a major version is also out. CLAUDE.md calls a breaking release rare and a maintainer's call, and a small, technically breaking change doesn't warrant one. Kwame describes the compatibility impact in his PR instead.